In one kind of Claude Code session, the thing that auto mode's classifier examines is the code that runs shell commands. That is a Code Mode session. The behavior holds even if you have set `autoMode.classifyAllShell` to `true`, the option that suspends your Bash and PowerShell allow rules in auto mode and in plan mode while the classifier reviews commands.